**Turning down a pending request for a higher spend limit**

If an organization decides against a spend limit increase request that is still pending, it can record the refusal through the Claude API. The request's ID goes into the path, and the path ends in `/deny`:

```
POST /v1/organizations/spend_limit_increase_requests/{spend_limit_increase_request_id}/deny
```

Among the beta organization endpoints, this `POST` call is the one named Deny Spend Limit Increase Request, and it applies to pending requests.